**Reviewer's checklist for an example in the Anthropic SDK for Rust**

The programs in `examples/` of anthropics/anthropic-sdk-rust are hand-written. The repository's CLAUDE.md defines an example as a runnable program against a real backend that uses only the public API and reads credentials and configuration from the environment. A reviewer can check the following points.

**Failures and values**

- Does the example use `?` wherever a call can fail? `unwrap` is not used in examples. A stream, for instance, is read with `try_next().await?`.
- Is a value from a known set an enum? Code should not compare strings for it.
- Is each message written at the point where it is printed or returned? It doesn't belong in a `const`.

**Models**

- Is the model ID a current one, or the generated constant for one?
- In a Bedrock example, is the ID an inference-profile model ID? It should start with `global.` or with a regional prefix such as `us.`.

**Formatting**

- Is there a single `use` statement for each crate? The rule covers examples too. A plain `cargo fmt` does not combine imports, while `./scripts/format` combines them in code.
- Is `json!` laid out like JSON? `json!({ "a": 1 })` stays on one line when it fits, and a longer value has one key a line. rustfmt leaves this macro alone.
- If the same change adds a module with child modules, is its file `foo/mod.rs`? A `foo.rs` beside `foo/` is not the accepted layout.